A help desk technician follows a colleague's notes for connecting Claude Desktop on 3P to Google Cloud's Agent Platform (formerly Vertex AI). The notes say to paste the client ID into a field called **Google OAuth client ID**, yet the technician's test machine shows only fields whose names begin with **Vertex OAuth**.

The difference comes from the app version. Before Claude Desktop 19.28495.1, the names of the **Google OAuth** fields in the **Vertex AI credentials** card started with **Vertex OAuth**. They are the same fields under an older name, used for in-app Google sign-in when **Credential kind** is **Interactive sign-in**.

On the older build, the technician enters the client ID and client secret in the matching **Vertex OAuth** fields and leaves the scopes field empty for the default.